Every few weeks, the operations staff at a language-learning company change the Claude model name in a config file. The app's dubbing assistant relies on async tools, meaning it answers slow audio generation calls with `status: "running"` results and sends the outcome later. Since only select models support this, a developer keeps a hand-typed list of allowed names and keeps forgetting to update it.

On the Claude API, the Models API removes the need for that list. Before sending a Messages API request, the code looks up the configured model and reads this value:

```
capabilities.async_tools.supported
```

The developer adds the lookup to the app's startup. If the value shows support, the app uses running results and declares the wait tool in `tools`. Otherwise it returns ordinary tool results. This check applies to the Claude API. Supported models differ on other platforms, such as Amazon Bedrock or Microsoft Foundry.